Chloe added one more styling option to a line of text in her Claude Code pane, and the whole drawing stopped showing up. She spent ten minutes reinstalling the mod before suspecting the edit.

A mod's `ui.render` hook returns an element tree, the nested description of what to draw. If the tree gives an element a prop it doesn't take, or puts a child where none goes, the hook fails and its drawing doesn't appear. This JavaScript breaks the first rule:

```javascript
const { Text } = $.ui.resolve(e)
return Text({ bogusProp: true, children: ['Count: 0'] })
```

A `hook skipped` line names the mod and the rule that the tree broke. For that `Text` in a pane, from a mod called `my-mod`, it reads:

```text
my-mod: ui.render hook skipped: returned the wrong shape (a tree Pane refuses: Text prop "bogusProp" is not allowed)
```

Chloe removes the prop that the line names.